The `organization_id` query parameter is listed as optional on Get Plugin Marketplace (`GET /v1/organizations/plugin_marketplaces/{marketplace_id}`), a Plugins API endpoint of the Claude API for Claude Enterprise organizations, but one kind of key cannot omit it. A key that has no organization of its own must pass `organization_id` on every call. The value is an organization's UUID or its `org_`-prefixed ID.